**Asking a customer for their shipping account key**

Lena is writing an integration that prints parcel labels for small online shops. It needs each merchant's carrier API key, and her first draft pops up a text box in the assistant labelled "Paste your key."

Her integration is a Model Context Protocol (MCP) server, and the text box is form mode elicitation, in which a server requests structured data from the user through the client with a JSON schema. Under the 2026-07-28 MCP specification, servers MUST NOT request sensitive information such as passwords or API keys via form mode.

The fit is URL mode elicitation, which directs the user to an external URL so the secret does not pass through the MCP client. Servers MUST use it for such information, and they can send it only to clients that declare support:

```json
{
  "_meta": {
    "io.modelcontextprotocol/clientCapabilities": {
      "elicitation": {
        "form": {},
        "url": {}
      }
    }
  }
}
```